**Q: Before I connect Pliant to Claude: I assume Claude sees only what my own Pliant account is allowed to see, and that it asks before changing anything. True?**

Both assumptions match what Pliant's listing in the Claude marketplace says. Its security statement reads: "Claude only accesses data permitted by your Pliant role." It goes on to say that changes require your approval. Pliant is a corporate card and spend management platform, so the data in question is your corporate spend, cards, team and accounting data. The same statement adds two more limits: card requests and limit changes follow your organization's approval rules, and the connector cannot transfer money or initiate payments.